**Briefing for accountants: reading an estimate from tax-season-organizer**

A client who uses Anthropic's Small Business plugin, from the anthropics/knowledge-work-plugins repository on GitHub, may hand over a quarterly estimate produced with its tax-season-organizer skill. The skill frames that document as prep material for a CPA, not as tax advice, and it requires Claude to spell out every assumption so that the accountant can adjust. Four points deserve a check.

**Bracket rate.** Federal income tax is figured at the rate appropriate to the business type and estimated annual income. Unless the client named a bracket, the default is 22%, and the skill requires that assumption to be noted. Income tax plus self-employment tax gives the total annual liability. The quarterly payment is that liability less payments made, divided by the quarters still ahead.

**Prior payments.** The skill has Claude ask, before calculating, how much estimated tax the client has paid so far this year. If the client didn't know, the calculation is of total liability, and the payments remain for the client to subtract or to confirm with the accountant.

**Safe harbor.** The estimate notes whether the client should verify payments against the prior year's tax. The figure to compare with is 100% of that tax, rising to 110% when adjusted gross income (AGI) exceeds USD 150k.

**Missed deadlines.** When a due date has passed unpaid, the skill directs Claude to name it and to put the catch-up amount on a line of its own, apart from the next payment. Penalty and interest are flagged as applying but are never estimated, because the skill assigns them to the accountant. If no quarters are left, the amount is due with the return.